**Q: Is the stakeholder-update skill in Anthropic's Product Management plugin just for weekly status emails?**

No, weekly status is only one of its intended uses. The skill's description names four situations. The first is writing a weekly or monthly status for leadership. The second is announcing a launch. Escalating a risk or a blocker is the third. The fourth is translation: taking one body of progress and turning it into an exec-brief version, an engineering-detail version or a customer-facing version. A product manager who has to report the same milestone to leadership, to the engineering team and to customers is therefore within the skill's scope, as is one who needs to raise a blocker outside the regular reporting cadence.